**How do I watch an Outcomes loop while it runs? I'm using Python and I'd like to see each draft and each grade as it happens.**

Stream the session's events and branch on `ev.type`. Outcomes, part of the Claude Managed Agents beta, adds a separate grader agent that checks a writer agent's work against your rubric and sends it back for revision. With the Anthropic Python SDK, open the stream as a context manager, pass the beta identifier `managed-agents-2026-04-01`, and iterate:

```python
import anthropic

client = anthropic.Anthropic()
BETAS = ["managed-agents-2026-04-01"]

with client.beta.sessions.events.stream(session.id, betas=BETAS) as stream:
    for ev in stream:
        if ev.type == "agent.tool_use":
            print("tool:", ev.name)
        elif ev.type == "span.outcome_evaluation_start":
            print("grading started")
        elif ev.type == "span.outcome_evaluation_end":
            print(ev.result)
```

Here `session` is a session that you already created and sent a `user.define_outcome` event.